One briefing is easier on an owner than two things to read, so a recurring report and its context snapshot are meant to arrive together in Anthropic's Small Business plugin. The single message opens with the summary of the report pack, continues with two or three lines from `business-pulse` (the skill supplying context), and ends with the workbook. Splitting these into separate deliverables is ruled out by the instructions of the `report-pack` skill.